Switching Claude's thinking off halfway through a Messages API conversation doesn't erase the cost of earlier reasoning: thinking blocks carried over from previous turns still count as billed input. The switch also causes a cache miss on cached messages. Timing matters as well, because the right moment is between turns, once any tool loop has finished. All three points concern changing the value of `thinking.type`, for example to `"disabled"` on Claude Haiku 5.5 at `high` effort or lower.